**Which models miss only Azure-hosted Foundry?**

Some models fall exactly one platform short of full coverage for background compaction, the Messages API beta also called async compaction. For three of them the gap is Microsoft Foundry (hosted on Azure), and each remaining supported platform lists them, including both Bedrock entries and Foundry hosted on Anthropic. A team that has no Azure-hosted deployment can therefore count them as candidates. The three are Claude Opus 4.7, Claude Fable 5 and Claude Fable 5.1.